Sofia, a front-end developer, is sketching a table for an admin screen that shows her company's tunnels, and she needs to know which columns she can fill.

The example 200 response of the Claude API's List Tunnels endpoint (`GET /v1/tunnels`) shows what a tunnel object in the `data` array looks like:

```json
{
  "id": "id",
  "archived_at": "2019-12-27T18:11:19.117Z",
  "created_at": "2019-12-27T18:11:19.117Z",
  "display_name": "display_name",
  "domain": "domain",
  "type": "tunnel"
}
```

Six fields appear: `id`, `archived_at`, `created_at`, `display_name`, `domain` and `type`, the last with the value `"tunnel"`. Sofia picks `display_name`, `domain` and `created_at` as visible columns and keeps `id` to identify each row. Because the Tunnels API is in research preview and may change without a deprecation period, she maps the fields in a single function. Her requests include the required header `anthropic-beta: mcp-tunnels-2026-06-22`.